**Does my effort value become dead config after I set `thinking={"type": "disabled"}` on Claude Haiku 5.5?**

It stays live. With thinking off on the Messages API, Claude Haiku 5.5 begins its answer or its first tool call right away, and the response contains no reasoning blocks. What remains is text and tool calls, and effort still applies to both, so keep choosing the level deliberately. The level also decides whether the request is allowed: Claude Haiku 5.5 turns off thinking only at `high` effort or lower. Claude Sonnet 5.5 has that same limit with its own off value, `"between_tools"`. Effort continues to apply there too, with the difference that progress updates still arrive as thinking blocks.